**Q: Claude Cowork generated our /on-brand skill from the brand docs. That means it's finished and I can roll it out, right?**

Not yet. The first /on-brand skill is a starting draft. Put it through your own brand review, and once it passes, tell Claude to harden it. With the brand folder selected in Claude Cowork, you can write:

```
Edit the /on-brand skill with my feedback.
```

Use that conversation to layer in your exception list, your sub-brand variations, your accessibility minimums and the phrasing you never want to see. This takes a few minutes of back-and-forth, and the skill enforces your system from then on.